On the second round of testing her recipe-card skill, a caterer wants to compare the new result with the last one and recall what she complained about before.

The "Outputs" tab of the eval viewer, part of the skill-creator skill in Anthropic's claude-plugins-official repository, shows one test case at a time. It displays the Prompt that was given and the Output, meaning the files the skill produced, rendered inline where possible. If grading was run, a collapsed Formal Grades section lists pass/fail for each assertion, or check. A Feedback textbox auto-saves as she types.

From iteration 2 on, two more items appear. Previous Output is a collapsed section with the last iteration's output, and Previous Feedback shows her earlier comments below the textbox. Those two give the caterer her comparison and her reminder.